So that a judge's first request already contains the problem, the orchestrating Claude Code session pastes the full text of problem.md from the run directory (DIR/problem.md) after the brief, character for character, and does not reconstruct it from memory or retype it. The file itself remains the authoritative text wherever the pasted copy differs. Having the statement at hand does not lift the rule that the judge keeps it out of query files, the questions written for workers. This addition accompanies each `math-proof-judge` launch in `/math-proof:siege`, from the math-proof plugin.